**I found a Zoom Contact Center doc that starts the service with just an entry ID string. I suspect that's not the form the current references push. Am I right?**

Yes. The partner-built Zoom plugin for Claude flags this as a drift signal in the samples validation summary of its contact-center skill. Some docs show a simplified signature:

```
service.init("EntryId")
```

Current references, according to the plugin, emphasize item-based initialization instead, meaning the service is initialized with an item object. The native lifecycles that the plugin confirms follow that form: on Android the service's `init` takes a `ZoomCCItem`, and on iOS the service is initialized with an item.